**Q: New to Skills on the Claude API. Once my skill is uploaded, what else goes into the message request in Python?**

Following the Claude Cookbook notebook "Building custom Skills for Claude" (October 15, 2025), you call the beta messages endpoint, name the skill in `container`, add the code execution tool, and pass three beta flags. Its discounted cash flow example looks like this:

```python
response = client.beta.messages.create(
    model=MODEL,
    max_tokens=4096,
    container={
        "skills": [
            {"type": "custom", "skill_id": modeling_skill_id, "version": "latest"},
            {"type": "anthropic", "skill_id": "xlsx", "version": "latest"},
        ]
    },
    tools=[{"type": "code_execution_20250825", "name": "code_execution"}],
    messages=[{"role": "user", "content": dcf_test_prompt}],
    betas=[
        "code-execution-2025-08-25",
        "files-api-2025-04-14",
        "skills-2025-10-02",
    ],
)
```

Here `MODEL` defaults to `claude-sonnet-5-5`, `modeling_skill_id` is the ID from the upload, and `dcf_test_prompt` is the user's request text. That example sets `max_tokens` to 4096.